Never proceeding on a name match alone is the privacy bar for a new prospect's records. When several CRM contacts or opportunities match, nothing is pulled from them or attached to them until the advisor identifies the right one. More generally, the advisor first sees the matches (file names, email subjects, the CRM record) and confirms which belong to the prospect, and only then is content read. Claude receives these instructions from the prospect-intake skill in Claude for Financial Advisors, a plugin from Anthropic.